Claude Opus 4.6, Claude Sonnet 4.6, and Claude Mythos Preview support both thinking modes of the Claude API. Extended thinking, where the request carries a developer-chosen `budget_tokens` value, is still accepted on all three. On the two Claude 4.6 models it is deprecated. A move to adaptive thinking (`thinking: {type: "adaptive"}`), in which Claude sets its own depth of reasoning, is worth considering for these models, though the API doesn't force it as it does on Claude 4.7 and later.